**Turning on agent teams in Claude Code**

Agent teams are off by default in Claude Code, since the feature is an experimental one that you opt into. Opting in takes a single environment variable: give `CLAUDE_CODE_EXPERIMENTAL_AGENT_TEAMS` the value `1`. Placing it under the `env` key of `~/.claude/settings.json` applies it every time `claude` runs.

```json
{
  "env": {
    "CLAUDE_CODE_EXPERIMENTAL_AGENT_TEAMS": "1"
  }
}
```